"Quality not checked" is the label that the claude-api skill's `/claude-api latency-optimize` workflow attaches to timings taken when a project has no eval, meaning no test of whether answer quality held. In that situation, any latency change to the Claude API application is only a proposal and is not reported as a win. The label tells a reader that the seconds were measured while the effect on answers remains unknown.